**Spot the errors: a log from a browser executor**

An application implements the Claude API's browser use tool (`browser_toolset_20260801`) by handling calls itself. In one turn Claude sent three `tool_use` blocks, each carrying `"toolset_name": "browser"`. The log shows what happened next.

| Order | `name` | What the executor did | What it returned |
|---|---|---|---|
| 1 | `navigate` | ran it, success | `tool_result` without `toolset_name` |
| 2 | `type` | ran it, failed | `is_error: true`, description, `toolset_name` echoed |
| 3 | `screenshot` | ran it, success | nothing |

Find three mistakes before reading on.

**Mistake one** is in row 1. The `"toolset_name": "browser"` field goes both ways, so every `tool_result` has to echo it, whether the call succeeded or not.

**Mistake two** is running the screenshot. A failure ends execution for the turn, and later actions must not be performed.

**Mistake three** is the missing reply in row 3. The next `user` message needs one `tool_result` for each call, skipped calls included, and an unanswered call gets the next request rejected. The correct reply has `is_error: true`, the echoed `toolset_name`, and exactly this text: `Not executed: an earlier action in this turn failed.`

Some of the behavior was right. The executor ran the calls in the order given. It reported the failed `type` call with `is_error: true` and a description. It also chose each action from the block's `name`, which identifies the member tool, and treated `input` as that member's parameters and nothing more.